Gathering data on a company that a corporate development team might buy takes six opening queries. The first covers the target's profile and the second its financials. Segments and customers come third, followed by relationships and the competitive landscape, then valuation and peers. Ownership is last and depends on whether data is available. If any answer is incomplete, Claude is instructed to split the query and follow up. This plan belongs to the Corporate Development reference of the tear-sheet skill in the S&P Global plugin.